**Q: We've run mobile builds on Bitrise for years. My understanding is that the Bitrise MCP Server goes beyond kicking off builds and covers store releases as well. Correct?**

Correct. The listing for the Bitrise MCP plugin in the Claude marketplace includes shipping releases to the App Store and Google Play among the server's capabilities. It names five areas of work that you can handle through an AI assistant:

- registering and configuring apps
- triggering and monitoring builds
- managing artifacts and caches
- orchestrating pipelines
- shipping releases to the App Store and Google Play

Builds are one item of the five, so the Bitrise MCP Server is described as reaching from app registration through to a store release.